# Worked example: collecting two finished calls with Claude's async tools in Python

Async tools on the Claude Messages API, on models that support them, let a loop run slow tools in the background and send final results afterward. Here `running` maps each `tool_use_id` to a future, and `packages` maps it to a package name.

```python
import threading
from concurrent import futures

running = {}
packages = {}
stop = threading.Event()

def run_tests(package):
    if stop.wait(timeout=10):
        raise RuntimeError("The test run was stopped.")
    return f"{package}: 227 passed, 1 failed (test_login)"

def take_finished(seconds):
    futures.wait(running.values(), timeout=seconds, return_when=futures.FIRST_COMPLETED)
    results = []
    for tool_use_id, future in list(running.items()):
        if not future.done():
            continue
        del running[tool_use_id]
        package = packages.pop(tool_use_id)
        error = future.exception()
        result = {"type": "tool_result", "tool_use_id": tool_use_id}
        if error is None:
            result["content"] = future.result()
        else:
            result["content"] = f"{package}: {type(error).__name__}: {error}"
            result["status"] = "failed"
        results.append(result)
    return results
```

Suppose the loop submits `run_tests` for `api`, submits it for `web` five seconds later, and then calls `take_finished(600)`.

**First collection.** The `futures.wait` call returns once any one future completes or the timeout runs out. About 10 seconds after it began, the `api` run finishes. Its future leaves `running`, while the unfinished `web` future is skipped. The result has the original `tool_use_id`, the content `api: 227 passed, 1 failed (test_login)`, and no `status` field.

**Second collection.** Now the program sets the shared `stop` event while `web` is still inside `stop.wait(timeout=10)`. The stand-in raises its `RuntimeError`, which completes the future. The next `take_finished` call builds a result under that call's `tool_use_id`, with `"status": "failed"` and content that joins the package, the error type and the message: `web: RuntimeError: The test run was stopped.`

Had both futures been done at the first collection, that one call would have returned both results.